**What the engineer receives from the Owner for an MCP tunnel**

To deploy a Claude Enterprise MCP tunnel, the engineer needs values that come from an Owner. A value beginning with `tnl_` is the **Tunnel ID**, and a hostname in the style of `abc123.tunnel.anthropic.com` is the **Domain**. Tokens take a separate path, through the secrets manager that the organization uses. All of this begins when the Owner opens **Organization settings > Tunnels** in claude.ai, clicks **Create tunnel**, and picks a name that is permanent.